**`invalid upstream (must be scheme://host:port)` at startup**

*The MCP tunnel proxy refuses my config. My route value is `http://10.0.0.5:8080/mcp`.*

The trailing `/mcp` is the cause. For MCP tunnels on Claude Platform (research preview), every upstream value in the proxy's `routes` map has to take the exact form `scheme://host:port`. A value containing a path is rejected when the configuration loads, with the error you quoted. Drop the path:

```yaml
routes:
  wiki: http://10.0.0.5:8080
```

A bare key such as `wiki` also needs `tunnel_domain` set. Keep the port in the value, because it is mandatory. The path belongs on the incoming request instead, since the proxy forwards the request path and query string to the upstream MCP server unchanged.